`CLAUDE_CONFIG_DIR` is the first thing to check when Claude Code in a dev container runs first-launch setup again after every rebuild, even with a volume mounted at `~/.claude`. The `containerEnv` object in `devcontainer.json` needs to set this variable to the volume's mount path. When it is missing, `~/.claude.json` remains in the container's home directory, and the rebuild discards the file together with its record that setup was completed.